Seeing 99.2% beside Spanish for Claude Sonnet 5.6, the developer of a pub-quiz generator tells the team that the model gets 99 of 100 Spanish questions right. A teammate adds that Claude Opus 5.6, at 99.6%, must be the better model.

Neither reading holds. In Anthropic's table for Global-MMLU, a multilingual benchmark, each score is a percentage of the same model's English score. Sonnet 5.6's 99.2% means its Spanish result is 99.2% of its own English result. Every column has its own baseline, so the table compares languages within a model and must not be used to rank models.

Differences under about 1 percentage point are within measurement noise. Sonnet 5.6's Spanish (99.2%) and French (99.0%) are effectively level, while its Yoruba figure of 95.0% is a real gap. All figures are zero-shot, with adaptive thinking at `max` effort.